**Release ordering question: do we flip on Check files first and then build file handling in our Inference hooks server, or the reverse?**

Ship the server change first. Inference hooks, a Claude Enterprise feature, expects your AI security server to return allow for any frame type it doesn't recognize. A server with no file rules sees the file frame as exactly that kind of unknown type, so it allows every upload. If an Owner turns on **Check files** before your update is live, the setting is on but every file gets through. Add and deploy rules for the file frame, then have the Owner enable **Check files**.